While fixing a checkout page, front-end developer Jonas wants Claude Code to work with his browser so that he can stop describing the page by hand. He cannot get the browser extension working from Claude Code, although a teammate in marketing uses the same extension every day. Their company's Claude for Enterprise organization has arranged that Anthropic does not store Claude Code prompts and replies.

That arrangement, Zero Data Retention (ZDR), explains the difference. The Claude in Chrome browser extension is not available in Claude Code with ZDR, so Jonas has nothing to repair on his machine.

Members of a ZDR organization can still use Claude in Chrome outside Claude Code where their organization allows it, which is what the teammate does. Jonas may do the same, knowing that the extension is not covered by ZDR and follows standard data retention policies.